Among the debugging steps in the `sql-queries` skill of Anthropic's Data Analyst plugin is one for type mismatches, the third item on its checklist for failed queries. The fix that the skill gives Claude is to cast explicitly when comparing different types. It shows two ways of writing such a cast, both converting a column named `col` to `DATE`:

```sql
CAST(col AS DATE)
col::DATE
```